**How much has to change to turn my working `messages.create` call in Ruby into a streamed one?**

Very little. The Anthropic Ruby SDK has a separate method, `anthropic.messages.stream`, which delivers the Claude API's response over Server-Sent Events (SSE), a format in which the server sends a series of events as the response is produced. It takes `max_tokens`, `messages` and `model` just as `anthropic.messages.create` does. What differs is the return value: you get a stream object and loop over it with `each`. Printing `type` in the block shows what kind of item each one is.

```ruby
anthropic = Anthropic::Client.new
stream = anthropic.messages.stream(
  max_tokens: 1024,
  messages: [{role: "user", content: "Name three rivers."}],
  model: Anthropic::Model::CLAUDE_OPUS_5_6
)

stream.each { |message| puts(message.type) }
```